Individual participant data (IPD) sharing, in Anthropic's clinical-trial-protocol skill, covers deidentified data at the participant level. Under the policy the skill writes into preliminary protocols, such data may be available to qualified researchers upon reasonable request once the primary manuscript is published, typically 6-12 months after publication. The stated uses are meta-analyses and secondary analyses. A request is submitted to the sponsor, must specify a research question, and requires a data use agreement.